A gym owner types "run the weekly one" between classes. She has no patience for being asked again what the report covers, or for a prompt asking whether the data may be fetched. A friend who runs a yoga studio has no connected tools at all and assumes he's shut out.

The "what not to do" list in the report-builder skill, from Anthropic's Small Business plugin, covers both of them. Claude is told not to interview an owner about a report they already defined, and to check `saved_reports.md` first, every time. It is told not to ask permission to pull data, because invoking the skill is the request to run it. And it is told not to treat "no connectors" as a blocker: the CSV path is a first-class mode, so the studio owner can upload an export instead.